**`ZoomVideoSDKVideoAspect` options**

The `ZoomVideoSDKVideoAspect_*` values set aspect ratio handling in the Zoom Video SDK's Canvas API on Windows, passed as the second argument of `subscribeWithView`. The partner-built Zoom plugin in Anthropic's knowledge-work-plugins repository lists four. `ZoomVideoSDKVideoAspect_Original` letterboxes or pillarboxes with no cropping. `ZoomVideoSDKVideoAspect_FullFilled` fills the window and may crop edges. `ZoomVideoSDKVideoAspect_PanAndScan` applies a smart crop to fill the window. `ZoomVideoSDKVideoAspect_LetterBox` shows the full video with black bars.

```cpp
canvas->subscribeWithView(
    hwnd,
    ZoomVideoSDKVideoAspect_PanAndScan,
    ZoomVideoSDKResolution_Auto
);
```